**Decision Guide: How Much Desktop Extension Access to Give in Claude Desktop**

Owners and Primary Owners of Team and Enterprise plans control desktop extensions through an allowlist under Organization settings > Connectors, on the "Desktop" tab. The right setting depends on what the organization wants.

**Members may use anything in the registry.** Leave the allowlist alone. It is disabled by default, and users can access all registry extensions until an Owner manually turns it on.

**Members may use only approved extensions.** Enable the allowlist, which blocks everything by default, then add what the team needs: click "Browse extensions", select one, and click "Add to your team". To withdraw approval later, use the "..." button and "Remove from allowlist." Expect users to lose the ability to install unlisted extensions, to download only from the sanctioned in-app registry, and to be unable to install MCP Bundles (MCPBs) by dragging or clicking.

**Members need an extension you built.** Since file installs stop under the allowlist, deploy it centrally. Click "Add custom extension", pick the `.mcpb` file, find it under Custom team extensions, then click "..." and "Add to team" to allowlist and enable it.

**Members should have no desktop extensions at all.** On the Enterprise plan, choose "Block all desktop extensions" under the allowlist switch. Installed extensions are turned off, allowlisted ones included, and new installs stop.

**You want to stop local modification.** The allowlist is not the tool for this. It does not guard against individuals tampering with local MCP file contents after installation.